Staff at an architecture studio say Claude for Excel "takes a while to start answering". Noor, their systems engineer, has only total durations on her dashboard and wants the moments inside each step.

Spans that Claude for M365 sends to a custom OpenTelemetry collector (Claude Enterprise or direct-provider deployments) carry timestamped events for lifecycle transitions:

| Span | Events |
| - | - |
| `agent.query` (the turn) | `exception`, `file_upload` |
| `agent.stream` (a model call) | `first_token`, `stream_complete`, `stream_error` |
| `agent.tool_execution` (a tool call) | `tool_init`, `tool_run`, `tool_result`, `tool_error` |
| `agent.compaction` (a summarization) | `compaction_start`, `compaction_complete`, `compaction_error` |
| `file.upload` (an uploaded file) | `exception` |

For the complaint, Noor compares the `first_token` timestamp with the start of its `agent.stream` span. If she charts tool timing as well, she should note that a PowerPoint slide worker's tool call has no `tool_run` event.